**Briefing: What You Agree To Before Joining Agent Battle**

**Status of the project.** Agent Battle ("Claude plays Minecraft") teaches Claude Managed Agents in a 45-minute hands-on session. It is published under `agent-battle` in Anthropic's `anthropics/cwc-workshops` repository of Code with Claude workshop materials. As a workshop demo, it is unmaintained and closed to contributions. Security reports go to security@anthropic.com, with no promise of a fix or a timeline.

**Relationship to Minecraft.** The README states that this is "Not an official Minecraft event." Anthropic is not affiliated with, endorsed by or sponsored by Microsoft / Mojang, and the Minecraft trademarks, characters and game are Microsoft / Mojang property. Each participant exports `MINECRAFT_EULA=accept`, which declares that they have read the Minecraft EULA and agree to it.

**Credentials and identity.** Two more variables accompany it. `PARTICIPANT` holds a unique name, and `ANTHROPIC_API_KEY` holds the API key, which can be skipped where the environment has OAuth or workload-identity SDK auth. The variables must be exported before Claude Code launches so that it inherits them.

**Permissions on your machine.** Setup begins with this command, followed by `/cwc-setup` at the Claude Code prompt:

```bash
claude --permission-mode acceptEdits
```

That flag allows the setup's shell steps to run without a y/n prompt for each. During setup, Claude installs dependencies, brings up the local Minecraft server and bot, links the bot to the event relay, and fixes what breaks, including Java, npm, ports, PEP-668 and stale processes. Success is marked by `▸ ready`, roughly 90 seconds into a cold first run and roughly 25 seconds on later ones. A participant without Claude Code runs `./setup.sh`, the same script, and handles any troubleshooting alone.